Partner contacts and the portal are handled in one Claude plugin by three tools, named `list_partner_contacts`, `create_partner_contact` and `invite_partners_to_portal`. The same plugin has two pairs of tools in which the second name adds a `_manage` suffix to the first: `flows` with `flows_manage`, and `quizzes` with `quizzes_manage`. All seven belong to EULER, a Claude marketplace plugin for managing a partner program and accessing a Partner Data Lake.